**Where Group Policy and Intune put Claude Desktop settings**

A Group Policy Object or an Intune configuration profile delivers Claude Desktop settings to a Windows PC by writing them to registry policy paths. Both paths outrank the local user folder `%LOCALAPPDATA%\Claude-3p\configLibrary\`, which has the lowest precedence. The middle rank belongs to user policy under `HKCU\SOFTWARE\Policies\Claude`. At the top is `HKLM\SOFTWARE\Policies\Claude`, known as machine policy, whose presence makes the app ignore user policy.